**My Claude agent never delegates unless I beg. Is there a "go deep" setting for a whole session?**

*Typing "use parallel agents" on every hard request is getting old.*

You can build one. Anthropic's Claude Platform example calls it an orchestration mode, a switch that holds for the entire session. While it is on, the model (the Python example runs `claude-opus-5-6`) is directed to put maximum thoroughness behind each substantive request: it scouts the task itself first, then fans the work out to parallel subagents by default. Turning it off doesn't remove anything. The same orchestration tool, named Workflow in the example, stays in place and returns to per-request opt-in. The switch relies on mid-conversation system messages, so your model and platform must support them.